Forward-compatible handlers for Compliance API remote sessions (Claude Enterprise only) follow two rules. First, they pass through any `status` or `product_surface` value they do not recognize, where `status` is the session's state and `product_surface` names the product that created it. Second, they ignore response fields they were not written to expect. An integration built this way keeps working as new statuses and product surfaces ship.